Some Claude Code plugins load from `~/.claude/skills/` or from the `.claude/skills/` directory of a project; these are called `@skills-dir` plugins. An organization that wants to block them uses the same blocklist it uses for plugin marketplaces, `blockedMarketplaces`, which only managed settings can hold. The entry names `skills-dir` as its source:

```json
{
  "blockedMarketplaces": [
    { "source": "skills-dir" }
  ]
}
```